Emergency Service Locations is a Zoom Phone endpoint group whose granular OAuth scopes name the resource `emergency_location`, without the word "service". According to the scopes reference in the Zoom plugin (anthropics/knowledge-work-plugins, `partner-built/zoom-plugin`), `phone:read:list_emergency_locations` lists locations and `phone:read:emergency_location` gets location details. `phone:write:emergency_location` adds a location, `phone:update:emergency_location` updates one and `phone:delete:emergency_location` deletes one. All five scopes are given with an `:admin` suffix and with a `:master` suffix.